**Q: I have a Python dict called `docs` in my MCP server, keyed by document ID. What's the simplest way to let a client see all the IDs?**

Expose them as a direct resource, which in the Model Context Protocol (MCP) is a read-only resource at a static URI with no parameters. With the MCP Python SDK it looks like this:

```python
@mcp.resource(
    "docs://documents",
    mime_type="application/json"
)
def list_docs() -> list[str]:
    return list(docs.keys())
```

The URI `docs://documents` is the address a client reads, and `mime_type="application/json"` hints that the response is JSON. Your `list_docs` function returns an ordinary Python list of strings built from the dictionary's keys, and the SDK serializes that list for you.